The trailing slash in a bucket's XML API path prefix, as in `/example-reports/`, keeps the prefix from matching other Cloud Storage buckets with similar names. It matters in the **Path prefixes** field of a Google Cloud connection in Claude Tag's federated agent access. Without the slash, `/example-reports` also matches buckets such as `example-reports-private`. With the slash, the prefix doesn't cover a bulk delete sent to `/example-reports?delete`, so have Claude delete objects one at a time.